Most Developer API keys for Claude are made in the Claude Console, but one setup sends developers elsewhere. When the key has to be created in the AWS Console, the product involved is Claude Platform on AWS. The reason is that this platform has its own keys, separate from the personal, service account and legacy workspace keys created in the Claude Console.